An allowlist of approved Model Context Protocol (MCP) servers is a short, published list of the local servers that an organization has vetted, each with a pinned version. Alongside it, the organization publishes the criteria that a new server must meet to join: an identifiable publisher, readable source, provenance metadata and a software bill of materials (SBOM). Administrators should make installing from this approved path easier for users than installing from an unapproved one.